**HIPAA status of `str_replace_based_edit_tool`**

*Claude text editor tool: HIPAA eligible or not? Which endpoint?*

Eligible. The text editor tool, the Anthropic-defined tool that lets Claude view, create and edit files, is eligible for HIPAA readiness. The applicable endpoint is `/v1/messages`, the Messages API, when a request includes the `text_editor` tool, for example version `text_editor_20250728` under the name `str_replace_based_edit_tool`. HIPAA readiness is a separate status from zero data retention. The tool is eligible for zero data retention too, and there restrictions apply to Covered Models. The tool itself is client-side, meaning that it runs in your own environment.